**Causes and fix for `resumption_token_unusable`**

`resumption_token_unusable` covers an expired resumption token, a request made outside the token's scope, and a token that the API can't use. It arrives as a 400 `invalid_request_error` from Resumable Messages, in beta on Claude Platform. The fix depends on the cause. For a scope problem, send the request again from inside the scope. For the other two causes, continue without a token.